**How to finish "Introduction to Model Context Protocol" on Claude Academy**

These steps follow the outline order through the last stretch of the Claude Academy course "Introduction to Model Context Protocol" (MCP), from the client lessons to the end.

1. Work through the part called "Connecting with MCP clients". Its five lessons begin with "Implementing a client". Next come "Defining resources" and "Accessing resources", then "Defining prompts", and last "Prompts in the client".

2. Open the quiz "Final assessment on MCP". It is the item directly after "Prompts in the client", and it is the only quiz in the course, labeled "Quiz 1 of 1". Claude Academy lists it at 5 minutes.

3. Continue to "MCP review". This lesson comes after the quiz, so the quiz is not the final item of the course. Both the quiz and the review lesson belong to the closing part, "Assessment and wrap up".

4. Look at the bottom of the course outline for the completion badge, which is the last entry listed.

From the quiz page, the "Previous lesson" link points to "Prompts in the client" and the "Next lesson" link points to "MCP review". A learner who wants another look at the prompt material before answering can go back one step from the quiz, and one step forward from it leads to the review.